Before approving a purchase, a chief technology officer named Henrik always asks two things about a security product: what AI sits underneath it, and whether it improves over time or stays as it was on installation day. This quarter he is looking at a defense against phishing and impersonation.

For Doppel, a social engineering defense platform listed on Claude Marketplace, the AI is Claude. Claude powers what Doppel calls its self-healing architecture. The listing ties that architecture to improvement, telling customers that "your security stack gets stronger with every decision." A security stack is the set of defenses that an organization runs together. The listing gives its reasoning as well: attacks are getting more sophisticated, so defenses should too. Henrik can record Claude as the answer to his first question, and Doppel's own claim of a stack that strengthens with each decision as the answer to his second.